**Restart deadline for configuration changes** is the Claude for Government setting that determines when Claude Desktop stops merely prompting for a restart and requires one. Most Config changes take effect when the member restarts the application, so Claude Desktop asks for the restart, then makes it mandatory once the deadline has passed. There is an exception on Claude Desktop 2.2553.0 and later: a few settings, such as the **Claude Desktop banner**, take effect in a running application with no restart.